**Q: Just wrote my first Claude Code skill, `summarize-changes`, which summarizes uncommitted git changes and flags risks. How do I know it works?**

Open a git project, make a small edit to any file, and start Claude Code by running `claude`. From there you can test the skill in two ways.

To check automatic invocation, ask something that matches the skill's `description`, the frontmatter field that helps Claude decide when to load it:

```text
What did I change?
```

To invoke it directly, type the skill name as a command:

```text
/summarize-changes
```

With either route, Claude should respond with a short summary of your edit and a list of risks.